A museum's digital team is building a tool that reads scanned exhibition posters alongside decades of curator notes and drafts catalog entries. The developer has been chopping the notes into small pieces and transcribing posters by hand, unsure what the model can take in.

Claude Sonnet 4.6 (`claude-sonnet-4-6`) accepts both text and images as input, so the poster scans can be sent as images next to the notes. Its context window, the amount of material it can work with in a request, is 1M tokens, which may make much of the chopping unnecessary.

Two limits shape the output. Claude Sonnet 4.6 produces text only, which suits catalog entries but rules out generated poster art. On the synchronous Messages API, its maximum output is 128K tokens, far smaller than the 1M-token context window.